"Assumptions" is the fifth part of the fallback proposal structure in the proposal-builder skill of Anthropic's Small Business plugin. It lists the conditions that the price depends on, in customer-visible language, and pairs each with what happens if things turn out otherwise. Two lines from the skill's example show an added charge and a separate quote:

```
  - Roof access by the existing ladder. If a crane or lift is required, add USD 1,800.
  - Existing electrical service is adequate. If an upgrade is needed, quoted separately.
```

The skill reasons that naming the consequence converts a dispute into a pre-agreed change order.